Telling whether a failed version upload reached storage in Claude Platform's Plugins API requires a reference point from before the upload. With one, you list the plugin's versions afterward and examine only the newer ones for your upload. If you saved nothing beforehand, the time of your first attempt is the fallback, and you examine versions created since then. The preferred reference point is the plugin's `latest_version_id`, noted before you send the Create a version request.